**Prompt evaluation for Claude: the five-step workflow**

A prompt can look well written and still perform poorly. Whether a draft is effective stays unknown until it has been evaluated objectively. Prompt evaluation, usually shortened to "eval", supplies that objective measurement: it gives a prompt a score, so that improvement becomes a systematic process and stops depending on guesswork.

The Claude Academy course "Claude with Google Cloud's Vertex AI" describes a typical eval workflow in five steps:

1. **Draft a prompt.** This is the text to be improved.
2. **Create an evaluation dataset.** The dataset is a set of sample inputs for the prompt.
3. **Feed the prompts through Claude.** Each input is merged with the prompt and the responses are collected.
4. **Feed the responses through a grader.** A grader is the component that scores the quality of each response.
5. **Change the prompt and repeat.** The revised prompt goes through the whole process again.

This sequence is typical, not mandatory. Eval workflows can be put together in many different ways, and both open source and paid tools exist for building them. The reason to learn the core process first is that it lets a developer begin with something small and scale up when the need arises.

One part deserves a caution. Implementing a grader that is effective involves real complexity, which the simple outline above does not show. The five steps are nonetheless a solid foundation for a developer who wants to build an evaluation system of their own.